**Q: I work with more than one official MCP SDK. Who makes sure they behave alike and keep up with the spec?**

That responsibility sits with the SDK working group of the Model Context Protocol (MCP). The group keeps the official SDKs consistent, conformant, and current with the specification, which covers both parts of your question: alignment among the SDKs and keeping pace with the spec. Felix Weinberger is the lead. On Discord, the group uses `#general-sdk-dev`. The channel name does not end in `-wg` the way most MCP working group channels do, so search for that exact string.